An awake computer, an open Chrome browser, and a running Claude Desktop app are all needed for a recurring browser job to work; if any is missing, it doesn't work. The job itself is a scheduled task created in Claude Desktop and set to require your computer. It holds your prompt, such as a request to review tomorrow's calendar, with one added line telling Claude to use the Claude in Chrome extension.